A science journalist drafts an explainer on sleep research with Claude's help. Her editor will not run a claim unless it can be traced to a published study, so she spends hours hunting for the paper behind each sentence.

Scholar Gateway (Beta), Wiley's connector for Claude, addresses this directly. It enables responses grounded in peer-reviewed sources, with verifiable citations, DOI links (links based on a paper's digital object identifier) and complete source metadata. She can follow a DOI link and confirm that a claim is backed by sourced research, which helps her AI-assisted work meet professional research standards. To set it up as an individual user, she goes to Settings > Connectors in Claude, clicks "Connect", and authenticates with her Wiley account. A Wiley subscription is needed, and the Beta covers Wiley content only.